**Mock interview: error handling for Claude's code execution tool**

*Interviewer:* An app on the Claude API enables the code execution tool. Where does a tool error show up?

*Candidate:* Inside the tool result block, in its `content`. For the Bash sub-tool it looks like this:

```json
{
  "type": "bash_code_execution_tool_result",
  "tool_use_id": "srvtoolu_01VfmxgZ46TiHbmXgy928hQR",
  "content": {
    "type": "bash_code_execution_tool_result_error",
    "error_code": "unavailable"
  }
}
```

That particular code says the tool is temporarily unavailable.

*Interviewer:* How many codes are there, and who can raise them?

*Candidate:* Six. The tool has two sub-tools, one for Bash commands and one for editing files. Four codes are shared by both: `unavailable`, `execution_time_exceeded`, `invalid_tool_input` for invalid parameters, and `too_many_requests` when the rate limit for tool usage is exceeded. Bash alone returns `output_file_too_large`, when a command's output goes over the maximum size. The text editor alone returns `file_not_found`, when it is asked to view or edit a file that doesn't exist.

*Interviewer:* Is the time limit 90 seconds?

*Candidate:* Those are two separate limits. Any tool call that runs past the maximum execution time returns `execution_time_exceeded`. The 90 seconds is an extra wall-clock limit on each REPL cell, and it applies with programmatic tool calling, which arrived with `code_execution_20260120` and isn't available on Claude Haiku 4.5.

*Interviewer:* A request carries a saved container ID that is 40 days old. Would you retry it as it is?

*Candidate:* No. Containers expire 30 days after creation, and referencing an expired one returns an error without restoring anything. I would remove the `container` parameter and send the request again to get a new container.